A developer at a small logistics firm is building a bot that posts shipment updates into Zoom Team Chat. In the data that Zoom sends, she keeps finding a string attached to each person, and another one attached to her bot. Before designing her database tables, she wants to know what these strings stand for.

They are JIDs. The partner-built Zoom plugin for Claude, kept in the anthropics/knowledge-work-plugins repository on GitHub, has a team-chat skill with a short reference titled "JID Formats (Quick Guide)". It defines the term in one line: "JIDs identify users/bots in Team Chat contexts." A JID can therefore refer to a human user or to a bot, and a column that holds JIDs may contain either kind. The same guide adds that these values should be stored exactly as received.